Kwame runs customer research for a logistics software company. His support tool is already connected to Claude, but half of what he knows about customers sits in a folder on his laptop: a survey export and several interview write-ups. He wonders how to get them into the same analysis.

Feedback stored outside connected tools goes into Claude as uploaded files. That covers NPS (Net Promoter Score) responses in CSV form, interview transcripts as PDFs, feedback forms and user research notes.

Kwame has two ways to upload. He can click the (+) button in the chat bar and browse his files, or he can drag and drop the files into the chat box area. He then mentions the uploads in his prompt, for example "I'm also uploading our NPS survey responses (CSV) and interview notes (PDFs)."